At noon on a busy Friday, a developer at an event-catering firm uploads a half-tested build of the menu-costing plugin, expecting it to sit in storage until Monday. In the Claude Enterprise Plugins API, that expectation is wrong for a plugin that is not pinned, meaning not fixed to a chosen version. A version sent to `POST /v1/organizations/plugins/{plugin_id}/versions` normally becomes the one members are served the moment it is stored.

There is a second risk: when content scanning is on, members can lose the plugin. The upload response may arrive before the scan has a result:

```json
"content_scan": { "status": "processing", "assessment": null, "reason": null }
```

A successful response with this value carries no verdict on the files yet. The developer should check `served_version_pinned` on the plugin first and treat any upload to an unpinned plugin as a release to staff.